`span.outcome_evaluation_*` events appear on the event stream of a Claude Managed Agents (beta) session only when that session is outcome-oriented, meaning the agent is working toward an end result that a grader scores against a rubric. They show the number of iteration loops and the grader's feedback process. The agent's own progress toward the outcome is reported separately, by `agent.*` events such as messages and tool use.